**Riverside and Claude: an overview**

Riverside is an end-to-end platform for creating videos and podcasts. It appears in the Claude marketplace as a connector, an integration that gives Claude tools for working in another product, and its listing sums up the purpose in one line: "Prep, edit, clip, and publish your videos and podcasts."

The connection begins with reading. After a user connects Riverside, Claude is able to read that user's transcripts and understand what the recordings contain.

From there, the Riverside listing describes work that Claude can do on the user's behalf. It says Claude can locate any moment across the user's episodes, cut clips and make edits. It also says Claude can clean up audio and add captions and branding. On the writing and distribution side, the listing names drafting show notes, drafting social posts and publishing to the user's channels.

Several of the connector's tools deal with creating and managing edits. Among them are `editing_create_edit_from_recording`, `editing_clone_edit`, `editing_cut_time_ranges`, `editing_apply_verified_edit_plan` and `editing_batch`. Two more, `editing_get_revision` and `editing_compare_revisions`, concern the revisions of an edit. Each of these names carries the `editing_` prefix, followed by a verb such as create, clone, cut or compare, with `editing_batch` as the exception that has no object after it.